`FORCE_HYPERLINK=0` makes Claude Code render its PR badge as plain text. The PR badge is the footer item, such as "PR #446", shown on a branch with an open pull request. Without this variable, Claude Code renders the badge as a hyperlink even when it can't detect hyperlink support in your terminal, a situation that commonly arises over SSH or in tmux.

```text
FORCE_HYPERLINK=0
```